**Timers and reminders on custom Claude for Android widgets**

A timer or reminder on a custom Claude for Android widget doesn't ring and doesn't send a notification. Custom widgets are the ones Claude makes in a chat for the home screen of an Android phone or tablet, and they are in beta on the Pro, Max, and Ultra plans.